**The `hold_key` action (`BetaComputerHoldKeyInput`)**

`hold_key` belongs to the computer toolset of the Claude beta Messages API. It holds down a key or key combination for a specified duration and uses the same key syntax as the `key` action. Its input type, `BetaComputerHoldKeyInput`, has two fields: `text`, the key or combination to hold, and `duration`, a number of seconds with a maximum of 300.

```json
{"text": "shift", "duration": 2}
```